**Q: I'm using dreaming from PHP, and I was wondering whether I get a say in where the results go. Can a dream write back into the memory store I gave it, or does it have to make a new one?**

You can choose, provided your Anthropic PHP SDK is recent enough. Version 0.42.0 (2026-08-13) added `output_behavior` to dream creation. It selects between two outcomes: creating a new memory store, or updating the input store (the one you supplied) in place.

Support for dreaming itself is older, having been added in version 0.37.0 on 2026-07-16. Releases from 0.37.0 through 0.41.0 therefore support dreaming but predate `output_behavior`, so upgrade to 0.42.0 or later if the option is missing from your installed SDK.